**Guided summarization**

Guided summarization is the technique of explicitly defining, in the prompt, a framework that Claude must abide by when it summarizes. The Claude Cookbook guide "Summarization with Claude" (August 2024) introduces it as an advanced technique and demonstrates it with `claude-sonnet-5-5`. It is done entirely through prompting. Changing the prompt's details can steer the summary to be more or less verbose, to include more or less technical terminology, or to work at a higher or lower level. For legal documents, the framework can direct attention to specific aspects.